**The two inputs needed to register a tunnel's CA certificate**

Registering a CA certificate on a tunnel with the Anthropic Terraform provider requires two strings: which tunnel, and which certificate. The tunnel usually comes from the `id` attribute of an `anthropic_beta_tunnel` resource, and the certificate's PEM text is typically passed in as a Terraform variable:

```terraform
tunnel_id          = anthropic_beta_tunnel.example_beta_tunnel.id
ca_certificate_pem = var.tunnel_ca_pem
```

These are `tunnel_id` and `ca_certificate_pem`, the required String arguments of `anthropic_beta_tunnel_certificate`. That resource has only one optional argument, which is `betas`.